**Worker thread in a workflow run is waiting on a tool call. Where do I answer? And how do I kill it?**

Answer on the primary stream, which is the session's event stream. In Claude Managed Agents (beta), each agent in a workflow run (one execution of an agent-written program that coordinates many agents) works in a session thread. Your client can list, read, and stream those threads exactly as it does any child thread, and it responds to their tool calls from the primary stream.

Stopping works at the level of the run. Ask the agent that started the run to stop it, and that stops the run's threads.